A finance manager at a catering business asks the company's lawyer how long to give a client to pay an overdue bill. The lawyer is also preparing a letter telling a rival to stop using the firm's logo and another asking a supplier to fix a breach.

According to the demand-intake skill in the litigation-legal plugin of Anthropic's claude-for-legal repository, common response windows are 14 days for payment demands, 30 days for cure and 7 days for cease-and-desist. The skill adds a condition: the contract or protocol may set the period.

These figures are offered as common values, not defaults. The skill asks what response window is reasonable given the claim during its "Posture for this matter" step, and the answer is later used as the compliance deadline given to the recipient.